**Q: The triage came back without conflicts. I can just have the clearance skill submit the trademark application now, can't I?**

A: No. The `clearance` skill in the ip-legal plugin of Anthropic's claude-for-legal repository does not file trademark applications. Its list of exclusions puts it this way: "Filing is an attorney task; this skill informs the decision to file." What `/ip-legal:clearance` produces is a first-pass triage memo with flags for attorney review. A result with no obvious conflicts means only that the triage found nothing, since the skill never concludes that a mark is clear. It says a registered trademark attorney evaluates before anyone adopts, files or invests in the mark.